**Q: New to this, so apologies if it's basic. My team works in Linear. Is there a starter project where I can tag Claude or hand it work there, and how does it get installed?**

Anthropic's claude-quickstarts repository has one called Managed Agents: Linear. It gives you an agent that you can @mention or assign in Linear, so both tagging and handing over work are covered. A Claude Managed Agent backs it and produces the replies. Installation goes through Linear OAuth with the setting `actor=app`. Like every project in claude-quickstarts, it comes with its own README and setup instructions, and you need a Claude API key to use it.